A university librarian is writing a handout on AI add-ons for graduate students. For each one she wants the complete set of actions it gives an assistant, spelled exactly, so that students can judge whether it suits their work.

For Kapture Browser Automation, the Claude marketplace plugin that controls web browsers through the Model Context Protocol (MCP) using Chrome DevTools, the list has 21 tools:

```
list_tabs, tab_detail, navigate, back, forward, reload, show,
click, hover, focus, blur, fill, select, keypress,
screenshot, dom, elements, elementsFromPoint,
console_logs, new_tab, close
```

Spelling needs care in her handout. Four names use underscores (`list_tabs`, `tab_detail`, `console_logs` and `new_tab`), while `elementsFromPoint` uses internal capitals, and the remaining sixteen are single lowercase words. The tools accompany Kapture's stated features, which include controlling tabs, filling forms, capturing screenshots, extracting page content and monitoring console logs.